**What a classic project is in Claude Cowork**

A project in Claude Cowork is a dedicated workspace that gathers related tasks together with their own files, context, instructions, and memory. This passage covers classic projects, which behave the same way in Cowork as in Claude. A new version of projects also exists, in beta.

Four things belong to each individual project:

- **Instructions** set the tone, formatting, or rules that guide how Claude works on every task in the project.
- **Scheduled tasks** are recurring tasks specific to that project.
- **Context** is material for Claude to reference: a local folder, a linked chat project, or a pasted URL.
- **Memory** is the context Claude retains from work done inside the project.

Memory is enabled for Cowork projects, so something Claude picks up while running one task can inform a later task in the same project. It does not pass from one project to another. A project does, however, share memory with chats that take place outside of projects. Turning off "Use account memory" under Memory on the project's page keeps the project's memory fully separate.

A new project created in Cowork is saved to the person's Claude account, which lets them pick it up from their other devices. One exception applies on Team and Enterprise plans that don't have Chat and Cowork unified, the option that turns on the combined chat and Cowork experience: there, a project created from an existing folder stays on that computer and isn't saved to the account.

Claude Code is outside the reach of classic projects, which aren't available in it. The new version of projects (beta) works in Claude Code where it's turned on.